A property manager named Yusuf would like help revising a tenant handbook and a maintenance cost workbook. His worry is getting back files in which he cannot tell what was altered.

Anthropic's Claude product overview addresses this under the heading "You have control and the final say." In Word and Excel, Claude's changes show as tracked edits or highlighted cells so the user can review them. Yusuf can go through the marked edits in the handbook and the highlighted cells in the workbook before he uses either file.

The overview makes two further statements. Claude cites sources, which gives Yusuf something to check a claim against. Claude also asks before it acts, if the user prefers that.